**The warm-up's usage shows a cache write. Proof that it works for extended thinking?**

*My `max_tokens: 0` call reports tokens under `cache_creation_input_tokens`, and my real calls use `thinking.type: "enabled"`.*

That number shows only that the warm-up wrote an entry in the Claude API prompt cache. It says nothing about whether your real traffic can read it. Extended thinking (accepted only on Claude 4.6 and earlier models and on Claude Mythos Preview) is rejected with `max_tokens: 0`, so your warm-up necessarily differs from production.

The field to inspect is `cache_read_input_tokens`, on the first real request after the warm-up. Use the first one specifically, because later requests can hit an entry that a real request wrote. Send it within the TTL as well, since an expired entry would hide the result.